**Our model picker has a "disable reasoning" checkbox. Should it be available when someone selects Claude Fable 5.1, or an older Mythos?**

Grey it out for both families at versions 5, 5.1 and 5.2. These six Claude API models always use adaptive thinking, and a request has no way to turn it off:

- `claude-fable-5-2`, `claude-fable-5-1`, `claude-fable-5`
- `claude-mythos-5-2`, `claude-mythos-5-1`, `claude-mythos-5`

Adaptive thinking means Claude itself determines when and how much to think, so a request that needs no thinking can still come back without a `thinking` block. A more useful control for these models is a depth selector tied to `effort`, for example `output_config: {"effort": "low"}`, where `low` is the level with the least thinking.